**Q: I've shipped enough telephony code to know that the basics are the easy part. A colleague told me the SignalWire plugin in the Claude marketplace also gets into production practice and what to steer clear of. Is that accurate?**

Your colleague has it right, going by the plugin's own listing. The description of the SignalWire plugin ends with the phrase "with production patterns and the traps to avoid." According to the listing, then, the plugin includes patterns for SignalWire applications in production along with the pitfalls a developer should avoid. That material accompanies its technical coverage of SWML call flows, REST APIs, the Server and Browser SDKs, SWAIG functions, and debugging.